Step 2b of `/scaffold-commerce-agent`, a command in the commerce-builder Claude Code plugin (`anthropics/commerce-agents`), is the plan-back step. Claude is told to present the whole plan in one message and to get a yes before writing code. The plan lists the role or roles, the layout, the shell and client, and identity binding per surface. It marks each backend method as live, sandbox, fixture, stub or absent. It also covers sessions, posture, renderer modes, the v1 flow index, gates, assumptions taken for skipped questions, and the reference tag or commit.